To leave several tasks running while you are away, give them to Claude all at once and say that it should begin without waiting for your confirmation. If some portion of the work needs to happen on a schedule, ask Claude to set that part up as a cloud scheduled task. Both options are available inside a Claude Code project, the public beta feature for Pro, Max, Ultra, Team, and Enterprise plans.